"Can the agent keep its web tool but wait for a confirmation each time it uses it?" asks Amara, who leads a market research group. Her engineer defines the agent with the Anthropic Terraform provider, as an `anthropic_beta_agent` resource (a Managed Agents agent).

The attribute for this is `permission_policy`. It is optional, and it sits on a per-tool entry in `tools.agent_toolset_20260401.configs`, such as `glob`, `grep`, `read` or `web_fetch`. It controls whether that tool's calls are auto-approved or require confirmation. This is a different question from the one answered by `enabled`, which decides whether Claude has the tool at all. Since the policy is set tool by tool, the engineer can treat two tools differently:

```terraform
tools = [{
  agent_toolset_20260401 = {
    configs = [
      { web_fetch = { permission_policy = { always_ask = {} } } },
      { read = { permission_policy = { always_allow = {} } } },
    ]
  }
}]
```